The example Deployment `agent-proxy-deployment.yaml` runs Claude Code's self-hosted Agent Proxy, the proxy that self-hosted runners register through, in the Kubernetes namespace `agent-proxy`. It starts one replica with the `Recreate` strategy, allows a 30-second termination grace period, and pins the image by digest. A `nodeSelector` and a `NoSchedule` toleration put the pod on a node pool that runs only the proxy. The placeholders take your registry, digest, pool label, pool name and taint key.

```yaml
spec:
  replicas: 1
  strategy:
    type: Recreate
  template:
    spec:
      terminationGracePeriodSeconds: 30
      nodeSelector:
        <pool-label>: <pool-name>
      tolerations:
        - key: <pool-taint-key>
          operator: Exists
          effect: NoSchedule
      containers:
        - name: agent-proxy
          image: <your-registry>/agent-proxy@sha256:<digest>
```